# Decision guide: limiting which skills Claude invokes in Claude Code

Out of the box, Claude can invoke any Claude Code skill that lacks `disable-model-invocation: true`. It does so through the Skill tool, which also exposes a few built-in commands, including `/init` and `/security-review`. Other built-ins, such as `/compact`, are not available that way. The right control depends on how much should be restricted and on whether the skill file can be edited.

**No skills at all.** Open `/permissions` and deny the tool itself:

```text
# Add to deny rules:
Skill
```

**Named skills blocked, or approved in advance.** Write permission rules. `Skill(name)` is an exact match, and `Skill(name *)` is a prefix match that accepts any arguments.

```text
# Allow rules: skip the prompt
Skill(commit)
Skill(review-pr *)

# Deny specific skills
Skill(deploy *)
```

Allow rules are not an allowlist. They remove the prompt for the named skills, and Claude can still invoke others.

**One skill whose file you own.** Put `disable-model-invocation: true` in its frontmatter, which takes the skill out of Claude's context entirely. Don't reach for `user-invocable: false` here, since that field blocks the user and leaves Claude able to invoke the skill.

**A skill whose `SKILL.md` you'd prefer not to touch.** The `skillOverrides` setting controls visibility from settings in place of frontmatter, which suits skills checked into a shared project repo.

**A skill from a plugin installed from a marketplace.** `skillOverrides` has no effect on these skills, so manage them with `/plugin`.